Priya, a data analyst, installed a Claude Code plugin that is supposed to give Claude access to her team's warehouse tools. Claude never seems to use them, and she has been restarting her terminal and asking the same question again to find out whether anything changed.

Her plugin bundles an MCP server, which is a Model Context Protocol server shipped inside the plugin. Claude Code can show that server's state directly. Inside a running Claude Code session, she types:

```text
/mcp
```

The `/mcp` command shows the status of the server. A healthy server is listed as connected. If the server is configured but never appears as connected, the problem lies with the server, and Priya's next step is to read the error it printed at startup by running `claude --debug` and opening the debug log.